**First cluster-level step for letting AKS pods call Claude through Entra? I also need some issuer URL and can't find it.**

Enable two features on the Azure Kubernetes Service (AKS) cluster for Entra Workload Identity, then read the cluster's OpenID Connect (OIDC) issuer URL:

```bash
az aks update \
  --resource-group <RESOURCE_GROUP> \
  --name <CLUSTER_NAME> \
  --enable-oidc-issuer \
  --enable-workload-identity

AKS_OIDC_ISSUER=$(az aks show \
  --resource-group <RESOURCE_GROUP> \
  --name <CLUSTER_NAME> \
  --query oidcIssuerProfile.issuerUrl -o tsv)
```

Hold on to `AKS_OIDC_ISSUER`, because the federated credential you create later on the managed identity takes it as its issuer. Turning on workload identity also installs the `azure-workload-identity` mutating webhook, the component that injects Azure identity variables into pods. There is nothing to deploy by hand on AKS; manual webhook deployment applies only to non-AKS clusters.